**What is the minimum my MCP server has to put in each entry of a `resources/templates/list` reply?**

Two fields: `name` and `uriTemplate`. In the Model Context Protocol (MCP) schema version 2026-07-28, each entry is a `ResourceTemplate`, a template description for resources available on the server, and the entries go in the `resourceTemplates` array of the result. The other six fields are optional: `title`, `description`, `mimeType`, `icons`, `annotations` and `_meta`. This result carries one template with only the required fields:

```json
{
  "resultType": "complete",
  "resourceTemplates": [
    { "uriTemplate": "file:///{path}", "name": "Project Files" }
  ],
  "ttlMs": 3600000,
  "cacheScope": "public"
}
```

The `resultType`, `ttlMs` and `cacheScope` fields belong to the surrounding result, not to the template.